A credential conflict in the Go SDK v2 for the Claude API cannot be caught at construction time, since the constructor returns no error. Each request sent through the misconfigured client carries the failure instead. The conflict arises from combining any two of `option.WithConfig`, `option.WithProfile`, `option.WithFederationTokenProvider`, `option.WithAuthToken` and `option.WithAPIKey`. On API version `2026-10-21`, the fix is to hand only the wanted one to `anthropic.NewClient`:

```go
client := anthropic.NewClient(option.WithAPIKey(apiKey))
```